**Is `hosts` on a Claude Tag rule event always complete?**

*Can I trust that field as the full list for a domain entry?*

Usually, with two exceptions to check. The `hosts` field of `ccr_agent_proxy_rule_created` and `ccr_agent_proxy_rule_updated` holds the entry's hosts after the change. A long list can be cut, and the event then has `hosts_truncated` set to `true`. The field is also empty, whatever the change was, when your organization uses a customer-managed encryption key or couldn't be checked for one. In that case the Activity Feed event keeps its IDs and leaves out the details. When either exception applies, read the Bundle's domain entries with the Claude Tag API, which is in beta for Claude Enterprise organizations only.